Step 5 (Receipts check) of the month-end-prep skill, in Anthropic's Small Business plugin, begins in the accounting ledger. The skill tells Claude that a document attached to a transaction counts as a receipt on file, so the ledger is checked before anything else. Each ledger reports attachments through its own field:

- QuickBooks: `AttachmentCount`
- Xero: `has_attachments`, which is returned only with `include_line_items=true`
- Zoho Books: `has_attachment`, on invoices and expenses